**Inclusion proofs and consistency proofs for the Access Transparency log: one spec, or do I need two?**

One. RFC 9162 (https://www.rfc-editor.org/rfc/rfc9162) defines both proof algorithms, and it also specifies the Merkle tree, the tree of hashes that the proofs are computed over. Anthropic's Access Transparency transparency log, currently in beta and read through the Compliance API, follows that RFC for all three.

The two proofs answer different questions. An inclusion proof shows that one event is committed in the log by reproducing the signed root hash. A consistency proof shows that the current log still extends an earlier checkpoint, the signed statement that commits to every entry up to that point. You can request proofs from the proof endpoints or compute them yourself from the log's hash tiles.